**Keeping per-request content out of a cached Claude prefix**

Timestamps and arbitrary user input differ on every call, so a prefix that ends on one of them never repeats. If a Claude Messages API request marks such a block for caching, a new entry is written each time and no hit ever occurs. The fix is to find where the static content ends and mark that last unchanging block, which lets every subsequent request read the same entry. That marker is the cache breakpoint, set with `cache_control`. It is safe anywhere in a prompt, and a single well-placed one usually suffices.